Validating an entire user flow through UI test automation is the job of an end-to-end testing agent called Zentester. It belongs to a larger suite that also has agents for coding and unit testing and specialized ones for work such as migrations, documentation and team-specific workflows. Anthropic's case study reports that the suite's maker, Zencoder, ultimately integrated the Claude Code SDK across all of these agents.